**Q: Which metric for its Slack data agent did Anthropic find most worth watching?**

Adoption. In an August 13, 2026 article on deploying Claude Tag for data questions in Slack, Anthropic's data team said this metric "turned out to be the single most actionable number we tracked." Adoption here means the share of the agent's queries that go through the governed layer instead of ad hoc SQL. According to the team, a dip for a given domain almost always has one of two causes: a skill file (the markdown instructions Claude reads) has drifted, or a new class of questions has appeared that the semantic layer doesn't cover.